**Am I right that Recruiter BFF's evaluate-role skill looks at one posting at a time, and that a link works as well as pasted text?**

Yes on both counts. The Recruiter BFF listing in the Claude marketplace says the evaluate-role skill scores one job posting, and it's used when the user pastes either a job description or a posting link and asks whether to apply. The posting is measured against two things: the user's background and what the user wants. The result is a straight apply-or-skip answer.